# Questions and answers: MCP tools, files and bundles in Claude Desktop

*We left `isDesktopExtensionEnabled` unset. Are MCP bundles that plugins pack kept off?*
No. As of Claude Desktop v20.10192.0 (2026-12-29), where tasks run on the user's computer, an unset value was not enough. You had to set it to `false`, or else set `isDesktopExtensionSignatureRequired` to `true`. Either choice kept such bundles off, even signed ones. Where tasks run elsewhere, `isLocalDevMcpEnabled` decided.

*Why did a connector's read-only tool run without a prompt?*
Version 20.3155.1 (2026-12-24) let read-only tools of known connectors run without asking in chats and tasks. There are two exceptions: the server's `toolPolicy` sets those tools to `ask`, or the managed setting `mcpPersistentAlwaysAllowEnabled` is `false`, in which case Claude asks first.

*Which setting lets Claude attach a file to a Gmail message?*
That is `mcpFileUploadsEnabled`. From v20.10192.0, a value of `true` also permitted Gmail attachments and saving files to Google Drive.

*Are plugins that people upload scanned?*
With `skillScanningEnabled`, they have been since v20.10192.0, which added uploaded plugins to what the setting scans.

*A skill with an Office file inside was saved, but showed a caution. Is that expected?*
Yes. Version 20.3155.1 changed `skillScanningEnabled` so that a skill could be saved with a caution when it holds Office files, most kinds of programs, or most archive formats other than .zip.